Making the Claude Managed Agents session tool runner end when your event loop ends requires one context shared by both in Go. The loop, a function you write and here called `followSession`, runs in a goroutine that cancels the context on return. The runner, the SDK helper that executes custom tools such as `runTests`, is created with that context. The shared context and its cancel function come from `context.WithCancel`.

```go
runCtx, stop := context.WithCancel(ctx)
go func() { defer stop(); followSession(runCtx) }()

runner := client.Beta.Sessions.Events.NewToolRunner(runCtx, session.ID, anthropic.SessionToolRunnerOptions{
    Tools:   []anthropic.BetaTool{runTests},
    MaxIdle: anthropic.Ptr(time.Duration(0)),
})
defer runner.Close()
```